An isolated gene or natural product that has not undergone significant human modification is a naturally occurring substance, and a diagnostic rule like "if level of X is above Y, patient has Z" is a natural correlation. A biotech or diagnostic claim reciting either one gets flagged for US subject-matter eligibility under § 101. This check is part of Screen 3 in `/ip-legal:invention-intake`, the disclosure-triage skill in the ip-legal plugin of Anthropic's claude-for-legal repository.